Before building a tutoring agent, an education startup lists three cloud routes to Claude in a spreadsheet. One column is headed "Who runs the agent service?", and a developer has filled in "the cloud vendor" for every row.

Two of those rows are wrong. Claude Managed Agents is in beta on all three platforms, and the operator differs:

| Platform | Operator of the service |
| --- | --- |
| Claude Platform on AWS | Anthropic |
| Claude Models on Google Cloud (Anthropic managed) | Anthropic |
| Amazon Bedrock | AWS |

The two AWS routes are the easiest to confuse. Going through Claude Platform on AWS gives the startup a service operated by Anthropic, while going through Amazon Bedrock gives it one operated by AWS. Each Anthropic-operated platform has its own guide describing what differs there.